An engineer at a design agency keeps a plugin's settings in two places. The root folder has a skill file whose header lists commands, a version and hooks, and `.claude-plugin/plugin.json` states a different version. She wants to know which values survive the upload.

In the Plugins API for Claude Enterprise organizations, a top-level `SKILL.md` adds to the manifest (`plugin.json`) when its YAML frontmatter declares plugin components under a manifest key, such as `commands` or `mcpServers`. The server merges those keys into the manifest, together with the frontmatter's `description`, `version`, and `license`. One key is excluded: `hooks` stay with the skill.

Conflicts go to `plugin.json`, which wins wherever both files set a value. In her plugin, the version from `plugin.json` is kept, `commands` is taken from the frontmatter if `plugin.json` doesn't set it, and the hooks remain part of the skill.